A command-line tool for database administrators asks Claude Opus 5.6 to plan migrations. Its author wants the terminal to print brief progress lines during the reasoning instead of sitting silent.

On the Claude Messages API, thinking titles, a beta feature, provide those lines. Three things are needed together: a streamed request, `thinking.display` set to `"titles"`, and the `thinking-display-titles-2026-12-01` beta header. In Python:

```python
client = anthropic.Anthropic()

with client.beta.messages.stream(
    model="claude-opus-5-6",
    max_tokens=16000,
    betas=["thinking-display-titles-2026-12-01"],
    thinking={"type": "adaptive", "display": "titles"},
    messages=[
        {
            "role": "user",
            "content": "In five steps, plan a no-downtime move of a 2 TB orders table.",
        }
    ],
) as stream:
    for event in stream:
        match event.type:
            case "thinking":
                print(event.thinking, end="", flush=True)
            case "text":
                print(event.text, end="", flush=True)
```

Leaving out a piece has different effects. If the request doesn't stream, the API treats `"titles"` as `"omitted"` and no titles appear. If the header is missing, the request fails with a 400 error.